**Q: Is there an official course from Anthropic on what AI can and can't do? How long is it, and do I get anything for finishing?**

Yes. Claude Academy, at academy.claude.com, has a course named "AI Capabilities and Limitations". It consists of 13 lessons, which start with introductory material, move through core topics such as Next Token Prediction and Steerability, and close with a wrap-up section. After the lessons comes a Course Quiz, and the last item in the course outline is a completion badge. You can reach the course at academy.claude.com/courses/ai-capabilities-and-limitations, where it is listed under Courses.